**Directory submission: who can submit a Claude plugin**

Submission to Anthropic's directory is open to anyone on a paid Claude plan, and no application to a partner program is needed first. Team and Enterprise plans add one condition: an Owner is the person who submits. The submission is made from the developer portal at https://claude.ai/directory/manage. A plugin, the thing being submitted, is a folder that packages skills, MCP connectors, commands and agents in any combination, with its manifest at `.claude-plugin/plugin.json`.